**Format and size rules for `gatewayInternalNetworks`**

`gatewayInternalNetworks`, the Claude Code managed setting (v2.1.268 or later) that allows a Claude apps gateway on owned public address space, is validated at `/login` before any gateway is contacted. Each entry must be an IPv4 block written as its first address and a prefix from `/8` to `/32`. The list holds at most four blocks, and no two may overlap. Entries from `managed-settings.json` and its `managed-settings.d/` drop-in files combine into one list under these limits. To narrow a block, replace its entry.